The `inference_data_privacy` attribute of the Anthropic Terraform provider's `anthropic_beta_workspace` data source has nested attributes that are filled under different conditions. `safeguards_storage`, which says where the data retained by Anthropic's safeguards systems goes, is included even if the organization doesn't have External Storage enabled. Each of the others, `human_review` and `transcripts_storage`, has a value only if the corresponding feature is enabled.